Go SDK self-hosted workers in the Claude Managed Agents beta enforce a tool call limit of 325 seconds, and this limit doubles as their backstop for wrapped MCP servers. A backstop is the limit that turns a hung call into an error tool result when the MCP client has no timeout of its own. In Go, a call stuck on an unresponsive wrapped MCP server therefore errors only after those 325 seconds pass.